The event types `agent.tool_use` (built-in tools) and `agent.mcp_tool_use` (MCP tools) are separate from `agent.custom_tool_use` in Claude Managed Agents. A loop written for custom tools therefore needs an extra branch that sends a `user.tool_confirmation` when one of these calls has `evaluated_permission === "ask"`. The developer writes `approve()` in this TypeScript branch, asking a person or applying a rule; an unattended run should answer `deny`.

```typescript
case "agent.tool_use":
case "agent.mcp_tool_use":
  if (event.evaluated_permission === "ask") {
    await client.beta.sessions.events.send(session.id, {
      events: [
        {
          type: "user.tool_confirmation",
          tool_use_id: event.id,
          result: (await approve(event)) ? "allow" : "deny",
        },
      ],
    });
  }
  break;
```